A new secret inherits whatever hosts and settings its credential already has, and those may differ from what you set up, because others can edit them. A rotation job should therefore fetch the credential, confirm the hosts and settings (the token endpoint too, if there is one), and only then send the replacement secret. For a Claude Tag Bundle credential, which Claude uses to reach outside services from Slack, the Python SDK call for that check is `client.beta.organization.claude_tag.bundles.credentials.retrieve`, part of the Claude Tag API beta for Claude Enterprise organizations.